An agency builds chatbots for several clients and logs the tokens that every request consumes. After enabling automatic handover to another model on refusals, its developer suspects that the top-level totals omit something.

Server-side fallback on the Claude API (beta, header `server-side-fallback-2026-07-01`) itemizes attempts in `usage.iterations`: a `message` entry for each model that declined, then `fallback_message`. Every entry has its own `model`, `input_tokens`, `output_tokens`, `cache_read_input_tokens` and `cache_creation_input_tokens`.

In Anthropic's example response, top-level `usage` shows 412 input and 264 output tokens, the same as the `claude-opus-4-8` fallback attempt. The declined attempt appears only in the list:

```json
{
  "type": "message",
  "model": "claude-fable-5",
  "input_tokens": 535,
  "output_tokens": 0,
  "cache_read_input_tokens": 0,
  "cache_creation_input_tokens": 0
}
```

The agency should log each entry. An attempt that runs server tools produces more than one entry, so the entry count doesn't equal the model count.